An orchard cooperative's developer does all setup in Python, using an SDK installed months ago. The frost-risk bulletin agent and its sandbox already have IDs, and the bulletin now needs to run on a timetable.

A deployment is how Claude Managed Agents schedules runs. Once the agent and environment IDs exist, setup code calls `deployments.create()` with `schedule`, `initial_events` (the kickoff) and `async_tools`.

Deployments are newer than the rest of Managed Agents, so an older install may not expose them. The developer checks first:

```python
hasattr(client.beta, "deployments")
```

The CLI equivalent is `ant beta:deployments --help`. When support is missing, the fallback is raw HTTP: `POST /v1/deployments`, sent with the `managed-agents-2026-04-01` beta header. An upgrade note beside that request should mark what simplifies to SDK calls later. The same check applies before using `client.beta.deployment_runs`.